At the end of term, a university lab administrator tidies up with a Go script. Some of the environments that students made for their agents should be removed, and others she wants to shelve. Her script has one cleanup function, and she wonders whether one call handles both cases.

The Anthropic Go SDK offers two separate beta methods. `client.Beta.Environments.Delete` sends DELETE /v1/environments/{environment_id}, and `client.Beta.Environments.Archive` sends POST /v1/environments/{environment_id}/archive.

```go
// deleteBody is an anthropic.BetaEnvironmentDeleteParams
deleted, err := client.Beta.Environments.Delete(ctx, environmentID, deleteBody)

// archiveBody is an anthropic.BetaEnvironmentArchiveParams
archived, err := client.Beta.Environments.Archive(ctx, environmentID, archiveBody)
```

The two calls also return different types. `Delete` gives `*anthropic.BetaEnvironmentDeleteResponse`, while `Archive` gives `*anthropic.BetaEnvironment`, so her script needs a separate variable and branch for each.